A proposal should end by telling the customer what to do, which a line like "we look forward to hearing from you" does not accomplish. One sentence with a real instruction takes its place. After it comes space for both parties to sign and date, and that is also where the fields are placed when DocuSign routes the document. In the proposal-builder skill of Anthropic's Small Business plugin, these last two parts are named "Next step" and "Signature block".